Tide tables never appear in a kayak-tour booking app's daily briefing, although its agent has searching and page fetching turned on. The environment was created in Python like this:

```python
environment = client.beta.environments.create(
    name="my-dev-env",
    config={
        "type": "cloud",
        "networking": {"type": "limited", "allow_package_managers": True, "allow_mcp_servers": True},
    },
)
```

The cause is the networking mode. In Claude Managed Agents, `limited` networking lets `web_search` and `web_fetch` reach only hosts found in `allowed_hosts`. This environment lists none, so the tools return no page and no search result, whatever the agent's tool settings say.

The remedy is to list the tide and weather sites that the job reads in `allowed_hosts`. The developer should choose those entries knowing that the opening is wider than the web tools: a listed host is also open to the sandbox.